# How to find an `ant` command, check its flags and inspect its traffic

The `ant` CLI calls the Claude API from a terminal, with commands in the form `ant <resource>[:<subresource>] <action> [flags]`. Three steps take you from not knowing a command's name to seeing what it sends.

**1. Find the resource.** Run the top-level help to print a local list of the API resources that the CLI exposes:

```bash
ant --help
```

Each resource in that list is also documented in the API reference, which covers endpoint-specific parameters, request fields and response schemas.

**2. Look up the flags.** Append `--help` to a subcommand to see the flags and parameters that it accepts. This works on every subcommand, including those for beta resources such as agents, which sit under the `beta:` prefix:

```bash
ant messages create --help
ant beta:agents list --help
```

**3. Watch the real exchange.** Help output tells you what a command accepts. To see what the command actually sends and what comes back, run it with `--debug`. The flag is global, so any `ant` command takes it, and it can go directly after `ant`, ahead of the resource and action:

```bash
ant --debug beta:agents list
```

The CLI prints the exact HTTP request and the exact HTTP response, headers and bodies included. Look for this text on standard error (stderr), which is the stream that `--debug` writes to.